A platform engineer at a game studio has two requests on his desk. Developers want to open Claude Code with the same company login they use for other internal tools, and the infrastructure group wants model requests to go to the cloud provider the studio has chosen.

The Claude apps gateway covers both requests. It is a self-hosted gateway, so the studio runs it itself. It signs developers in with the organization's identity provider (IdP), the system behind the company login, and it routes inference, meaning the model requests, to the cloud provider that the organization configures.

Once the studio runs the gateway, a developer signs in to Claude Code with corporate SSO (single sign-on) through `/login`, or from VS Code. The gateway is one of six ways to set up team access to Claude Code; Claude for Teams or Enterprise is the one recommended for most teams.